Operational tasks that once stalled in Jess Yan's backlog now get automated, and her sense of what she could ship next has widened. She traces both gains to a single habit: building agents against the product she manages, Claude Managed Agents. In the claude.com article "Product development in the agentic era," she calls this a "two-pronged payoff" and notes that automating the long tail of operational work comes once the product is live.